**Code review: a Python settings module for Claude Opus 5**

A pull request adds this file to a service that calls Claude Opus 5 on two platforms:

```python
MODEL_IDS = {
    "claude_api": "claude-opus-5",
    "amazon_bedrock": "anthropic.claude-opus-5",
}
INPUT_USD_PER_MTOK = 5.00
OUTPUT_USD_PER_MTOK = 25.00
```

*Comment on `MODEL_IDS`.* Both strings are correct for Claude Opus 5. Before anyone edits them, they should read the Claude Platform page "Model IDs and versioning" (https://platform.claude.com/docs/en/about-claude/models/model-ids-and-versions), which explains how model IDs, aliases, and pinned snapshots work. Please link it in a comment above the dictionary.

*Comment on the price constants.* These are base prices per million tokens (MTok) and nothing more. If the service sends work through the Batch API, input and output are discounted by 50%. If it uses prompt caching, Claude Opus 5 bills cache reads at $0.50 / MTok, 5-minute cache writes at $6.25 / MTok, and 1-hour cache writes at $10 / MTok. The cache read rate differs by model, so a formula built on these numbers should not be reused for another one. The full price list, batch discounts and prompt caching rates included, is on the Pricing page at https://platform.claude.com/docs/en/about-claude/pricing.

*Comment on the file as a whole.* Nothing here records that Claude Opus 5 is a legacy model. Its status is Active (legacy), with retirement not sooner than July 24, 2027, and Claude Opus 5.6 is the current Opus model. Add a pointer to "Model deprecations" (https://platform.claude.com/docs/en/about-claude/model-deprecations), where Anthropic lists lifecycle status and retirement commitments for every Claude model, so that whoever maintains this module can check any ID added later.